Developers who reach Claude through Microsoft Foundry, Claude Platform on AWS, Amazon Bedrock, or Claude Models on Google Cloud, whether Google managed or Anthropic managed, have a stable way to measure input tokens before sending a message. Those on Amazon Bedrock (bedrock-runtime) have it too, by way of Amazon Bedrock's `CountTokens` API. The feature is token counting, which is also stable on the Claude API, where every active model supports it.